The error "applies only to repAction metrics" in Common Room analytics comes from combining two incompatible ways of calling the tool. One example would be asking for a per-rep count such as `metrics: ["recordsAddedToSep"]` while also passing a `repMetrics` or `sepDestinations` filter. Those filters belong with `metrics: ["actions"]` or `["records"]`, which return action counts and rows, with `sepDestinations` being optional. The roi-attribution skill in the Common Room plugin documents both shapes for `commonroom_query_analytics`.